**Data and privacy**, under **Organization settings** in claude.ai, is where Claude Enterprise adds a Google Cloud KMS customer-managed encryption key (CMEK), an irreversible action. Find **Encryption keys** and click **Add key**. Enter a **Display name**, select **Google Cloud KMS**, tick the checkbox confirming you have read the CMEK documentation, and click **Continue**. Check that the key has the **Organization label** shown, paste its full resource name into **Key resource name**, and click **Add**.